A compliance officer has stopped caring about one GitHub source of community skills and asks to have it taken off his list. He uses the Legal Builder Hub plugin from Anthropic's claude-for-legal repository, where such sources are called watched registries.

The plugin's `customize` skill has a guardrail that reads "Never delete a section." When a user wants to "remove" a watched registry, the skill tells Claude to offer to mark it `[Paused]` and to explain the effect: pausing keeps the install history but stops update checks.

He runs `/legal-builder-hub:customize`, asks to remove the registry, and receives the offer to pause it. If he accepts, the hub no longer checks that registry for updates, while the history of what he installed from it stays in place.